**I set `user_location.timezone` to "West Coast" on a Claude Managed Agents search tool and got rejected. What else is checked besides formatting?**

The time zone has to be a valid IANA name such as `America/Los_Angeles`. It is one of three web tool settings that the API rejects for reasons tied to the search and fetch providers:

1. A `user_location.timezone` that isn't a valid IANA time zone name.
2. A `user_location.country` that the search provider doesn't support. That message ends in `user_location.country: not a country the search provider supports`.
3. A domain in `allowed_domains` that Anthropic's crawler is not allowed to access.

The `user_location` setting localizes `web_search` results. Here it is in a Python config entry:

```python
{
    "name": "web_search",
    "user_location": {
        "type": "approximate",
        "country": "US",
        "timezone": "America/Los_Angeles",
    },
}
```

These checks run on agent create and update, and on session create or update with `tools`.